Before writing the conversation loop for a recipe-planning app on Claude Fable 5.2, a developer wants a design that never spoils the reasoning Claude hands back between turns.

Claude Fable 5.2 has preserved thinking, so the Claude API runs a prefix check: each returned thinking block must still follow the same `system`, `tools`, and earlier messages it was produced after. The design that fits is an append-only integration, built on three habits.

1. Return every assistant turn exactly as the API gave it, keeping thinking blocks even when their text is empty.
2. Construct `system` and `tools` one time per conversation, and resend that same copy on each request.
3. Add every update as a new message at the end, and leave it in place afterward.

When a user announces a new dietary preference midway, the app states it in a fresh message and leaves the system prompt untouched.